An occasional contributor to a project, or a developer still getting to know a codebase, may not have the repository on their machine. Claude Code can work on it anyway, with no local clone and no development environment to prepare, provided the repository is on GitHub and the person has access to it. The feature to use is a cloud session, in which Claude Code runs remotely instead of locally.